**Q: In a clinical-trial-forecast report, what goes in the narrative and what goes in the appendix?**

The style guide of Anthropic's clinical-trial-forecast skill (anthropics/life-sciences repository) divides the work by purpose. The narrative follows the stages of the simulation model and shows how each one is grounded, meaning the data and the modelling choice behind each adjustment. The appendix carries the exact mathematics, parameters, scenarios and validation.

The guide also governs how the narrative reads. It must be an argument told in prose, with tables holding the numbers and figures in support. In the guide's words, it "is not a table of numbers with connective fragments between them." Dataset tables, adjustments, arithmetic and citations stay, carried by short paragraphs that explain what each number means for the forecast.